**Predict the result: five lines against a Claude model record**

Each line below runs after this Python SDK call to the Claude Models API. Decide what happens before reading the answer.

```python
m = client.models.retrieve("claude-opus-4-8")
caps = m.capabilities   # assume here that it is not None
```

**Line A: `m.display_name`**
It evaluates to `"Claude Opus 4.8"`. This is the name meant for people to read.

**Line B: `m.id == m.display_name`**
It is `False`. The `id` is `"claude-opus-4-8"`, the string that goes into requests, and the record stores it apart from the readable name.

**Line C: `m["capabilities"]`**
It raises `TypeError`. The HTTP response is nested JSON, but the Python SDK converts all of it into typed attributes, so only dot notation such as `m.capabilities` works.

**Line D: `caps.effort.max.supported`**
It is `True` for Claude Opus 4.8, which means the model accepts `effort: max`. To ask about another level, change one word: `caps.effort.low.supported`, `caps.effort.medium.supported` or `caps.effort.high.supported`.

**Line E: `caps.context_management.compact_20260112`**
The safe prediction is "possibly `None`". Whether a model supports context management is read from `caps.context_management.supported`, but this sub-entry can be `None`, and code has to check it before doing anything with it.

**About the assumption.** The setup assumed that `capabilities` holds an object. Real code cannot, because `capabilities` may also be `None`. Lines D and E therefore belong inside a guard:

```python
if caps := m.capabilities:
    top_effort = caps.effort.max.supported
    manages_context = caps.context_management.supported
```